**Collecting typed text in a Claude Code mod**

A mod that needs the user to type something, such as a note, can draw a field whose text reaches the mod's `onSubmit` function on Enter. For multi-line entry, give it `rows` of 2 or more. The field below shows `Note: Type a note and press Enter` in the terminal, and `addNote` is the mod's callback. This is the `Input` element. It and its dropdown counterpart, `Select`, are supported on three surfaces: terminal, Desktop, and VS Code.

```javascript
Input({ key: 'new-note', label: 'Note', placeholder: 'Type a note and press Enter', value: '', submitLabel: 'add', onSubmit: addNote })
```